# Worked example: moving a codebase to a new API client with Claude Code

A developer needs every API call under `src/` switched to a new client. The job spans many files and will take a while to run.

**1. Arrange a notification.** Hooks in Claude Code are shell commands that fire when a Claude Code event occurs. The developer wants to leave the desk during the work, so the first request is:

```
add a Stop hook that sends a desktop notification when you finish
```

Claude writes the script and wires it up.

**2. Switch to plan mode.** Plan is the permission mode in which Claude proposes changes and the developer approves them before anything is modified. It is the recommended place to start whenever a change touches multiple files, because seeing the proposal builds trust in what Claude is about to do. The developer presses Shift+Tab until "plan" shows.

**3. State the entire job in one request.**

```
update every API call in src/ to use the new client
```

Handing over one file at a time would give Claude nothing to parallelize. With the whole job in view, Claude can start subagents, which are specialized agents that work in parallel and keep their activity from cluttering the main conversation. Multi-file refactors and broad codebase searches are the typical cases, and Claude often starts subagents on its own.

**4. Review and approve.** Claude returns a full proposal, and no file has moved yet. The developer reads it and approves.

**5. Walk away.** The `Stop` hook sends the desktop notification when Claude is done, and the developer comes back to look over the result.